"Layout-fork by item count" is a carousel pattern in the widget-templates reference of the `build-mcp-app` skill (mcp-server-dev plugin, anthropics/claude-plugins-official). It has an MCP app widget choose its layout from the number of items it receives. When the condition below holds, the widget shows a detail/PDP layout; with more than one item, it shows the carousel, a horizontal scroll rail of cards.

```js
items.length === 1
```

The branch belongs in the widget's JavaScript, which keeps the tool schema flat.